**How much scheduling logic do I have to build on my side for dynamic workflows in Claude Managed Agents? I'm picturing a job queue and a worker per thread.**

None. In Managed Agents (beta), the agent starts and directs workflow runs itself, so your client has no orchestration code. It reads one session event stream and reacts to five event types:

- `workflow_run.created`: a run began, so record its ID.
- `workflow_run.status_ended`: the run ended, so drop its ID.
- `agent.custom_tool_use`: run your own tool and send the result back if `evaluated_permission` is `"allow"`.
- `session.status_idle`: check whether the work is done.
- `session.status_terminated`: stop reading.

Python code dispatches with `match event.type`, and TypeScript code with `switch (event.type)`. If any tools pause for confirmation, you also need a branch that answers those calls.